**Who decides customization policy in Claude Enterprise? IT? Security?**

Customization is the Governance decision in a Claude Enterprise rollout. It involves the administrator in the Owner role together with whoever owns change management and enablement at your company, such as an AI Center of Excellence. Your security lead joins as well if the governance posture isn't the Owner's alone to set.

What these people need from the Owner is the set of governance posture options and an account of what each option asks of members. Don't rely on department names when picking the owner, because titles differ across companies; look for the person accountable for change management and enablement.